Elena contributes to an open-source project hosted on a `googlesource.com` server. Each time she reopens her work in Claude Desktop, her network monitor shows one request to the project's code review server, and she wonders what sends it.

It is Claude Code's Gerrit change lookup. When a Claude Desktop Code tab session starts or resumes on a trusted checkout whose `origin` is a `googlesource.com` host, Claude Code asks that host's `-review` server for the open change matching HEAD's `Change-Id`. The request is anonymous and happens once per start or resume. In an allowlist, the pattern is `*-review.googlesource.com`.

Other session types skip the lookup, so her terminal sessions don't send it, and no other Gerrit host is contacted. The lookup is optional, and `CLAUDE_CODE_DISABLE_NONESSENTIAL_TRAFFIC` disables it.